Someone who wants to ask Claude about deals, tenants, properties, vacancies or CRM records kept in Yardi Deal Manager has a marketplace plugin for that task. Clear answers delivered instantly are what the listing promises for questions on those five subjects. The plugin making this claim in the Claude marketplace is called Yardi Deal Manager.